**I'm building an inventory table of our Claude API service accounts. What fields come back for each one?**

In Anthropic's example response for the List Service Accounts endpoint, `GET /v1/organizations/service_accounts`, each entry in the `data` array has eleven fields:

- Identity: `id`, `name`, `description`, `type` and `organization_role`.
- Creation: `created_at` and `created_by_actor_id`.
- Update: `updated_at` and `updated_by_actor_id`.
- Archiving: `archived_at` and `archived_by_actor_id`.

Archived service accounts are excluded by default, so add `include_archived=true` to the query if your table should cover them too. To make the call, use an OAuth access token with the `org:admin` scope, since Admin API keys are not accepted by this endpoint.